The general counsel of a growing logistics firm notices that standard replies get written, circulated informally and never removed. He wants a process that follows each one from first draft to archive.

The legal-response skill in Anthropic's Legal Productivity Plugin, found in the knowledge-work-plugins repository, describes a template lifecycle in seven stages. Creation means drafting from best practices and team input. Review is the legal team's review and approval of the content. Publication adds the template to the template library with metadata. Use means generating responses from it. Feedback tracks when templates are modified during use, to identify improvement opportunities. Update revises them when laws, policies or best practices change. Retirement archives templates that are no longer applicable.

Under this order, a template on his team is approved before it enters the library, and an obsolete one is archived.